**Q: My skill is right there in the `/skills` list in Claude Code, so it obviously loaded. Yet Claude never uses it, however many times I ask for that kind of task. What gives?**

Two causes are worth checking. First, look at the skill's badge in `/skills`. A "user-only" label means Claude won't trigger the skill on its own. The setting to look for in the skill's frontmatter, the block at the top of its `SKILL.md`, is this one:

```yaml
disable-model-invocation: true
```

With that line present, Claude doesn't invoke the skill by itself.

Second, if that setting is absent, compare the skill's description with the words you use in your request. Claude may skip a skill whose description doesn't match how you phrase the task.